A mistaken approval of Gmail MCP tool delegation could hand a server the user's private emails through sampling, the Model Context Protocol (MCP) feature by which servers request model output from clients. That example illustrated the high risk of privacy leaks or abuse, perhaps calling for a classifier, if a client called other servers' tools in its own agentic loop. A client could build this with technically no spec change, such as a tool picker in the approval flow with same-server tools on by default. SEP-1577, created on 2025-09-30, described it as a follow-up beyond its scope.